**Q: I've used multi-solver setups before, and I'm skeptical. If several reasoning-only solvers failed, why does math-olympiad insist on one more deep-mode agent?**

The skill's argument is that some problems hide from pure reasoning. According to Anthropic's math-olympiad skill, problems with √n or log n answers are often invisible to pure reasoning because the optimal structure is the asymmetric one. The tight-budget solvers use thinking only, while the deep-mode agent may run bounded local computation, so it may find a construction they couldn't see. The instruction given to the deep agent says so directly: "If n≤10 brute force reveals a pattern the tight-budget solvers missed, that pattern IS the proof structure." For that reason the skill says not to skip this step after an abstention.